Owners, connectors, IT and security, success metrics, and spend visibility are the matters Anthropic says a revenue team should decide before it pilots Claude in sales. Anthropic calls these five items setup decisions and places them ahead of the pilot. They are listed in the guide "Building an AI-native revenue organization," which the company published for revenue leaders on September 15, 2026.